If a session ends after round three of tuning a Claude-powered app against an eval, the next session still needs to know what was tried and how it scored. Hill-climbing handles this by writing loop state to disk, which also gives the app's owner a history to look through. Any spot that suits the repo will do for those files, and when there is no reason to choose another, the suggested one is `.claude/hillclimb/<flow-name>/`.